A recipe app has finished a trial in which its Claude Platform workspaces wrote to the company's own Amazon S3 bucket. The developer assigned to clean up plans to start in AWS by deleting the IAM roles that let Anthropic in, since that looks like the quickest way to end the flow.

For customer-owned storage with Enterprise Frontier Safeguards (EFS), which is in beta, removing access is the final step. The order is:

1. Take the bucket off each workspace.
2. Keep the bucket, and Anthropic's access to it, while its status is **Draining**, which means no workspace uses it now but one did.
3. Remove Anthropic's access.

The first step has a consequence that the team needs to agree on beforehand: a workspace that stops sending Sealed Safety Data to the customer's bucket leaves EFS.